**Why is there no Request more button?**

*A teammate at another office can ask for a bigger budget right inside Claude Desktop. We're on a Claude apps gateway too, but I can't find the button. What unlocks it?*

The **Request more** button lets you ask for a higher limit when you're at or near your own weekly or monthly spend limit. It needs Claude Desktop 20.10192.0 or later and a Claude apps gateway, and it appears only when all of these hold:

- The gateway's version supports these requests.
- The gateway's configuration sets `admin_groups` and doesn't set `blocked_message`.
- You aren't a member of `admin_groups`.

If your app is current and you're close to your limit, ask whoever runs the gateway about its version and those two settings.